**Decision guide: how much weight a Binder Gauntlet developability number carries**

The developability reference of Binder Gauntlet, Anthropic's miniprotein binder design skill, gives Claude one general rule: report values, compare them to reference proteins or controls, and do not invent pass/fail cut-offs. The cases below show how strongly particular results may be stated.

**Is a dedicated aggregation predictor installed?**
- If Aggrescan3D, CamSol, TANGO/WALTZ or NetSolP is installed, and licensed where required, run it and say which one was run. TANGO, CamSol and NetMHCIIpan carry academic/commercial restrictions. Aggrescan3D standalone and NetSolP are openly distributed.
- If none is available, label the result "heuristic only". The heuristic is sliding-window mean Kyte–Doolittle hydrophobicity (window 5–7) with β-propensity, flagging windows that are high in both and not buried in the model.

**Is the number a SAP-like score?** This per-residue score follows Chennamsetty et al. 2009. It sums, over atoms in a 5 Å (or 10 Å) sphere, each atom's SASA (solvent-accessible surface area) divided by the max side-chain SASA of that residue type, times Black & Mould hydrophobicity with Gly = 0. Report the maximum and list the free-surface residues with SAP > 0. Their count is judged against the positive control or reference proteins, not a fixed cut-off.

**Is the number a protease-site count?** Count only canonical sites in DSSP loop/coil whose relative SASA exceeds 30%. The site rules are K/R not before P for trypsin, F/W/Y/L for chymotrypsin, before D for Asp-N and after E for Glu-C. Present the result as a flag list for the lab's protease/serum assay. It is not a prediction, because hyperstable helical bundles resist proteolysis in practice.